A cloud architect holds a Google Cloud service account key for an analytics project. Claude sessions need that access, but he doesn't want the key file copied to the shared machine that runs his company's proxy.

Saving it in the organization's settings, as a credential in a bundle in **Organization settings > Claude Tag**, gives him that result with the self-hosted Agent Proxy. For a Google Cloud service account key or a private key, the proxy gets only a token made from the key. The provider sets that token's lifetime. The key itself stays with Anthropic, which stores it.

This differs from static secrets saved in the same place. A bearer token, a password, or an AWS secret access key goes to the proxy as it is when a request needs it, while these two kinds of key never do.